A freelance developer adds a customer support chat to a bakery chain's website. The page loads, but her first line of integration code fails because the object she is calling does not exist yet.

The web troubleshooting guide for Zoom Contact Center in the partner-built Zoom plugin, kept in Anthropic's knowledge-work-plugins repository, lists this symptom as "`zoomCampaignSdk` Is Undefined." The stated cause is timing: her calls happen before the readiness event. The SDK signals that it can be used through an event named `zoomCampaignSdk:ready`, and code that runs ahead of that signal finds nothing to call.

The guide's fix is to wait for `zoomCampaignSdk:ready` before calling SDK methods. In practice she takes the calls that were running as soon as the page loaded and holds them back until that event has fired.